**Q: I'm fairly new to Claude and have been letting the SDK's tool runner handle tool calls for me. Now I have a slow tool that I'd like to make async. Is there a runner option I should flip?**

There isn't one, because the SDK tool runner isn't available with async tools. To use them, you build an async tool loop yourself and call the Messages API directly.

That puts the conversation in your code's hands. You declare the wait tool in `tools`, ideally on the first request, since adding it later invalidates the prompt cache. You also send the results yourself. A late result, meaning one that arrives after the conversation has moved on, goes at the end of `messages`.